**Q: Am I right that with the Vibe AI plugin I can just ask Claude in plain language what was decided on a call, and it answers from my own meeting records?**

Yes, that matches how the Vibe AI plugin is described in the Claude marketplace. The listing's own example is to ask Claude "what did we decide in Thursday's client call", and it says that the answer comes from your Vibe AI record. The example question is ordinary English: it identifies the meeting by day and type and names no tool. The plugin pulls what was said, decided and assigned from meetings and calls captured with Vibe Bot, Vibe Dot or the Vibe AI app, so a call captured in one of those ways is what the example relies on.